# Troubleshooting: a CMEK key can't be added or attached on Claude Platform on AWS

When setup of a customer-managed encryption key (CMEK) stalls on Claude Platform on AWS, compare your situation with the requirements below.

**Are you following the right procedure?** Creating an AWS KMS key in your own AWS account and attaching it to a workspace through this flow applies when **Account managed by AWS** appears in the Claude Console sidebar. Without that label, switch to "Set up CMEK with AWS KMS".

**Can your IAM principal reach the key features?** Signing in takes `aws-external-anthropic:AssumeConsole`. Adding a key takes `aws-external-anthropic:RegisterKey`. Viewing keys takes both `aws-external-anthropic:ListKeys` and `aws-external-anthropic:GetKey`.

**Does the principal have everything for attaching?** It needs either `aws-external-anthropic:UpdateWorkspace` or `aws-external-anthropic:CreateWorkspace`. On the key itself, it also needs `kms:DescribeKey`, `kms:Encrypt`, and `kms:Decrypt`. If your trouble is only with selecting the key from a list, check `kms:ListKeys` and `kms:DescribeKey`, which that optional step requires.

**Has Anthropic refused the attachment?** Anthropic can decline when the Compliance API is off, or when your organization has not been approved for Access Transparency. Both conditions must be met before you attach.

**Is the workspace eligible?** The Default Workspace cannot take a CMEK key, and the target workspace must not have a key attached already.

**Did you expect older data to move to your key?** Existing data remains under Anthropic's key. For that reason, a new workspace is the ideal place to attach a CMEK key.